`endpoint_url`, in the Claude API's beta Update a Telemetry Destination request, is the new base URL of the destination's OTLP/HTTP endpoint, where OpenTelemetry spans are delivered. It can be at most 2048 characters and follows the same rules as on create. Changing the hostname or port first removes every registered header, so include the new endpoint's headers in the same request. Changing only the path leaves the headers in place.